**Keys that Claude Desktop v3.1623.0 reads from two sources**

`sshHostAllowlist`, `disableDesktopLocalSessions` and `disableSshSavedPasswords` are managed settings keys that restrict SSH hosts, turn off local sessions and turn off saved SSH passwords. Claude Desktop v3.1623.0 or later reads them from both server-managed settings (pushed through the admin console) and Claude Code's MDM policy or managed settings file on the computer. For versions before v3.1623.0, set each key in server-managed settings too. By default, those versions apply the keys from server-managed settings alone once Desktop has fetched them.